**Q: My code retries a refused Claude API request and expects fallback credit to apply automatically. Sometimes there seems to be nothing to redeem. Am I missing a step?**

Two things have to be true before fallback credit applies on Claude Platform. First, the refusal needs to carry a credit token, and only some refusals do, so your code should check for the token before it plans on redeeming anything. Second, the retry has to match certain conditions, so a token by itself doesn't guarantee that an arbitrary follow-up request qualifies. The Fallback credit redemption reference spells out both halves: when a refusal has a credit token, and what a retry must match.